Take a Claude Messages API request with tool definitions, a system prompt and several conversation turns, with one message block marked for caching. The cache then holds the tools, followed by the system content, followed by the messages through the marked block inclusive. Blocks after the mark fall outside it. This span, ordered `tools`, `system`, `messages` and closed by the block designated with `cache_control`, is the prefix that prompt caching stores.